Claude Cowork can generate Excel files that contain working formulas. A spreadsheet it produces can include functioning VLOOKUP formulas, conditional formatting, and multiple tabs, so the output is not limited to CSVs that need fixing afterward. Spreadsheet generation belongs to the document creation work that Cowork, Claude's agentic feature for multi-step tasks, performs on paid plans (Pro, Max, Ultra, Team, and Enterprise).